**Three dials: package version, API version and beta header**

A request sent to the Claude API through the Anthropic TypeScript SDK (`@anthropic-ai/sdk`) is shaped by three separate settings.

The first is the version of the npm package, which generally follows SemVer (semantic versioning). The convention has exceptions: a minor release may be backward-incompatible when the change touches only static types and leaves runtime behavior intact, when it alters internals that are technically public but not intended or documented for outside use, or when it is not expected to affect the vast majority of users in practice.

The second is the API version, which every request to the Claude API uses. In this SDK it follows from the first dial: requests use whichever API version was current when the installed major version was released. Moving to a newer API version therefore means upgrading to a new major version of the SDK. API version `2026-10-21` first appears in SDK version 1.0.0.

The third is the beta header, an identifier that switches on one beta feature. Beta features are offered before general release so that developers can test new functionality and give early feedback. Most of them, though not all, are reached through the client's `beta` property, and the header goes in the `betas` field when the message is created. This request enables context editing:

```typescript
const client = new Anthropic();
const response = await client.beta.messages.create({
  model: "claude-opus-5-6",
  max_tokens: 1024,
  messages: [{ role: "user", content: "Summarize the plot of Hamlet." }],
  betas: ["context-management-2025-06-27"]
});
```

Both `2026-10-21` and `context-management-2025-06-27` contain dates, but the former is an API version tied to the SDK's major version, and the latter is a beta header that you list in the call.